Memory in Claude Cowork in the cloud is the same memory used in chat, so Claude can start from what it already knows about how the user works. Users can view, edit, and delete what Claude remembers at any time. By default, Claude doesn't save topics some people consider sensitive, such as health information, unless "Include sensitive topics in memory" is turned on in Settings > Your Claude (Settings > Memory in the older Settings layout). Government ID numbers, criminal history, financial account numbers, and immigration status are never saved.